Getting a commerce agent running in days is the goal Anthropic set for engineering teams that build shopping or store-management agents on Claude. Anthropic says such a team needs harnesses, patterns and guardrails to reach that point, and it gathered them into one release, which arrived in time for holiday season planning. A live demo for every vertical and an engineering deep-dive explaining the construction came out alongside it. The release is Anthropic's blueprint for building commerce agents on Claude.